**Q: We have several GPUs and plenty of time. If I run Binder Gauntlet longer and the scores improve, I've got better binders, haven't I?**

Not necessarily. The guide for Binder Gauntlet, the miniprotein binder design skill in anthropics/life-sciences, says a day of session time with interface redesign evens out the scores, but only experiments can show whether that produces better binders. It adds that the checks matter even more as the search gets stronger.

Using the extra hardware is simple. The steps are independent, so several GPUs can run generators and predictors side by side, either on one machine or as cluster jobs. The only thing you need to change is the budget sentence in the design brief.